`change.md`, the file describing a round's change in an eval hillclimb on a Claude app, sets the limit on quoting: a custom results page built beyond `report.html` quotes transcript lines only where `change.md` already quotes them. Material from the test split, the held-out cases, is treated more strictly. Its transcripts, artifacts and judge explanations are never quoted or embedded. The page links to those files, and the session that proposes changes does not open them.